**Worked example: sizing up Lawstronaut for a team of four**

Suppose four researchers want to use Lawstronaut, a Claude marketplace plugin that gives Claude legal data through the Lawstronaut MCP (Model Context Protocol) server. They want to know the starting cost, the coverage and the available tools.

**Cost.** Lawstronaut's listing says plans start at $15 per user per month. At that starting rate, four users come to 4 × $15 = $60 per month. The figure applies only to the starting price.

**Coverage.** According to the listing, the server spans 170+ jurisdictions and gives access to legislation, regulations, case law, regulatory guidance, enforcement actions, legislative history and more. If the researchers need case law and enforcement actions, both are named types of material.

**Tools.** The server has ten listing tools:

```
list_jurisdictions
list_portals
list_domains
list_subdomains
list_categories
list_subcategories
list_law_types
list_authority_types
list_issuing_authorities
list_documents
```

Five further tools complete the set:

```
get_document_text
get_markdown
get_document_with_version
get_source_url
horizon_scan
```

Going by names alone, the team can match tools to its questions. `list_jurisdictions` refers to jurisdictions, `list_law_types` to types of law and `list_documents` to documents. Among the other five, `get_document_text` refers to a document's text and `get_source_url` to a source address.

**Result.** The four researchers would be looking at $60 per month at the starting rate, a claimed reach of 170+ jurisdictions, and fifteen named tools.